**The hcpcs_codes connector requirement**

`hcpcs_codes` is the MCP (Model Context Protocol) connector that the `procedure-coding` skill in Anthropic's Claude for Healthcare plugin uses for HCPCS Level II codes. It is mandatory for that code set. The skill's README marks the connector "Required for HCPCS-II coding" and adds that "the skill will not propose Level II codes from memory." The CPT side is set up differently, since its connector is optional.